**Q: New to the Claude API here. Is there a knob for "be thorough" versus "use fewer tokens"? And does it need one of those beta headers?**

That knob is the effort parameter. It controls token usage by trading off response thoroughness against efficiency. On new models it also replaces `budget_tokens`, the manual thinking setting, as the way to control thinking depth.

You do not need a beta header for it. Effort first launched in beta for Claude Opus 4.5 on November 24, 2025, which explains why an older example might include a header. On February 5, 2026, the header requirement was dropped and support for Claude Opus 4.6 was added.